While reading transcripts from a language-learning flashcard generator, an engineer notices that version three of the Claude prompt contains two examples copied from the eval set. Deleting that round would lose history, and a message in team chat will not reach whoever opens the report next month.

A hillclimb eval report lets the doubt travel with the result. In the hillclimb/v2 `state.json`, each version is a `Variant`, and its optional `suspicious` field takes an object with one string, `note`:

```json
{
  "id": "v3",
  "suspicious": { "note": "Prompt includes two examples taken from the eval set." }
}
```

When the renderer builds `report.html` and finds this field, it displays a WARNING badge and a tooltip for that variant. Versions that raise no concern simply omit `suspicious`, since the renderer hides whatever is absent.